# Design note: error handling and logging with the Anthropic SDK for Rust

**Branch on the code, read details second.** An API error in the Anthropic SDK for Rust exposes an error code through `error_code()` and additional data through `details()`. A breaking change in version 0.2.0 (2026-12-16) kept `ErrorDetails` variants only for codes that have data. Types such as `AlreadyMemberErrorDetails` were removed, and a code without data yields `ErrorDetails::Unknown` from `details()`. Our handlers therefore match on `error_code()`, which has an `ErrorCode` variant for each of those codes, `ErrorCode::AlreadyMember` among them.

**Cover the newer codes.** Version 0.2.0 added `organization_mcp_servers_disabled` and `organization_media_urls_disabled`. Version 0.3.0 (2026-12-18) added `schema_compilation_rate_limit_exceeded`. Each gets its own branch in our handler.

**Log the error text.** Since 0.2.0 the text of an API error shows the error type and details, so writing that text to the log records both.

**Inspect configuration failures.** `ConfigError` gained `downcast_ref` in 0.2.0, and our startup code may use it when reporting a configuration problem.

**Take request ids from the response.** We record the request id next to each log entry. In 0.3.0, `Unvalidated` lost its own `field()`, `header()`, `request_id()` and `request_workspace_id()`, so headers and the request id are obtained by calling `with_response()` or `raw()`. That release also renamed the underscore-suffixed getters of `Unvalidated` to `field()`, `header()`, `request_id()`, `fallback_from()` and `drag_from()`. A method called `request_id()` on `Unvalidated` is now the renamed getter, and we do not use it for logging.